Out at a weekend market, a food truck's tablet asks a Python service to have Claude translate the daily menu. Mobile data is patchy, and some calls time out. The developer's handler looks at HTTP statuses, so it has nothing to work with when no reply ever arrives.

The Anthropic Python SDK raises `anthropic.APIConnectionError` for an error that has no response, such as a network failure or a timeout. A branch for it, written against the latest SDK version, separates those cases from errors that the Claude API sent back:

```python
client = anthropic.Anthropic()

try:
    client.messages.create(
        model="claude-opus-5-6",
        max_tokens=1024,
        messages=[{"role": "user", "content": "Translate to Spanish: grilled corn"}],
    )
except anthropic.APIConnectionError:
    print("Connection failed")
except anthropic.APIStatusError as e:
    print(e.status_code)
```

One exception applies to streamed requests: when the connection drops in the middle of a stream, this branch might not catch the error.